Spotting that a federation rule was enabled in another workspace depends on timing when you use the Anthropic Terraform provider. Once any `terraform apply` runs after the change, a refresh-only plan, one of the scheduled checks for changes made outside Terraform, no longer shows it. Before such an apply, this command reports it:

```bash
terraform plan -refresh-only
```